A user who hands over narration text for an AI video with `--generate-audio` switched on should find those exact words inside the prompt, in quotation marks, surrounded by the description of camera, lighting and framing. The text may be dropped only when the prompt is pure action with nothing spoken, and even then Claude is supposed to check before removing it. This instruction comes from the QuickDesign skill's reference file `script-and-duration.md`, which ships in the quickdesign plugin of the GitHub repository anthropics/claude-plugins-community.